**commit-push-pr in anthropics/claude-code: is Claude supposed to explain each step as it goes?**

No. The Claude Code command file `.claude/commands/commit-push-pr.md` asks for tool calls only, all delivered together. Its final instruction reads: "You have the capability to call multiple tools in a single response. You MUST do all of the above in a single message. Do not use any other tools or do anything else. Do not send any other text or messages besides these tool calls."

"All of the above" refers to the four steps listed before it: creating a branch if on main, making a single commit, pushing the branch to origin, and opening a pull request with `gh pr create`. Commentary, extra tools and additional actions are all ruled out by that wording.